A logistics company's internal tools team writes a script to manage Claude's settings across its dispatch channels in Slack. Every URL the script tries answers `404`, even a plain list request, and the developer starts hunting for typos in the paths.

The script is calling the Claude Tag API, which is in beta and open only to Claude Enterprise organizations. Two conditions make all of its endpoints return `404`. The first is a missing beta header, so each request must carry this line:

```text
anthropic-beta: experimental-claude-tag-2026-10-21
```

The second is that the API isn't enabled for the organization. When the header is present and spelled exactly but nothing changes, the developer should confirm that the company is a Claude Enterprise organization. Editing paths or IDs fixes neither cause.